**Positive and negative controls for a Claude API eval**

Laboratory experiments include controls, which are samples whose outcome is known in advance, to prove that the instrument works. An eval of a Claude API application needs the same thing. Its instrument is the harness (the code around the model call) together with the grader (the function that turns an output into a score).

The positive control is the *oracle run*. It feeds the reference answers, or a variant that should score near 100%, through the entire pipeline. Because the input is known to be good, a failing oracle points at the harness or the grader as broken.

The negative control is the *null baseline*. Empty output, a constant answer, or the majority class all serve. This input is known to be bad, so it should fail, and a null baseline that gets through shows that the grader is too lenient.

Both controls belong before the first full pass. The two runs take minutes, and they expose most wiring bugs before a full pass has been spent on them.

Controls say that something is wrong, while saved trajectories show where. A full trajectory is kept for each (case, rep), a rep being one repeated trial of a case. It holds all messages, each tool call with its result, any errors, and what the grader itself received and returned. The report's full viewer displays trajectories in its Transcripts tab, and the lite report links to them from its per-case rows. With these records, an unexpected score can be attributed to the model or to an eval bug without running anything again. No other single habit does as much to make an eval debuggable.